Halfway through a change, the developer of a board-game rules helper has edited one string so that Claude traffic stays within one geography, and she wonders whether that finishes the job.

It covers one of two steps. On Amazon Bedrock's `bedrock-runtime` endpoint, regional endpoints (CRIS) route traffic through specific geographic regions, and using one requires both of these:

1. Swap the `global.` prefix on the model ID for a regional prefix that this particular model takes. Each model offers its own endpoint types, so she checks hers.
2. Address the request to an AWS region that the chosen prefix covers.

With the Anthropic Python SDK and Claude Opus 4.6, both steps look like this:

```python
from anthropic import AnthropicBedrock

client = AnthropicBedrock(aws_region="us-west-2")

message = client.messages.create(
    model="us.anthropic.claude-opus-4-6-v1",
    max_tokens=256,
    messages=[{"role": "user", "content": "Explain how trading works."}],
)
```

She installs with `pip install -U "anthropic[bedrock]<2"`, since models numbered 4.6 or lower can return a 400 error under API version `2026-10-21`.